**Q: I already have a Brightcove login, so I assume that's all I need to hook it up to Claude?**

A: A login alone is not enough. The Brightcove MCP server, which connects Claude to a Brightcove account, has two requirements in its Claude marketplace listing. First, you need an MCP client that supports remote servers with OAuth. Second, your Brightcove account must have the MCP server enabled. Sign-in uses OAuth 2.0, an authorization standard. Once you are connected, every action runs under your Brightcove account's permissions, so what the assistant can do through the server follows what your account is allowed to do.